The config checker in an aquarium store's stock-intake service rejects any Claude model name that ends in a long run of digits, on the theory that such a name is a typo. The service reads fish suppliers' shipping lists into fixed fields, and the developer wants to try Haiku 4.5 for the job.

That job uses structured outputs, which make Claude's response follow a JSON schema sent with the Claude API request. Among the model IDs that support the feature, two end in a date:

- `claude-haiku-4-5-20251001`
- `claude-opus-4-5-20251101`

Both are valid, so the checker needs to let them through. The dates are easy to swap: the Haiku ID ends in `20251001` and the Opus ID in `20251101`. The other supported IDs, such as `claude-haiku-5-5` and `claude-opus-4-8`, carry no date suffix.